**Q: Can a Claude Code hook tell a fresh start from a resumed session? I'd like the matcher values for the other session-level events too.**

It can. The `SessionStart` matcher filters on how the session started, so `startup` and `resume` separate those two cases. Each of these events matches on a different field:

| Event | Matcher filters on | Values |
| :- | :- | :- |
| `SessionStart` | how the session started | `startup`, `resume`, `clear`, `compact`, `fork` |
| `SessionEnd` | why the session ended | `clear`, `resume`, `logout`, `prompt_input_exit`, `other` |
| `Setup` | which CLI flag triggered setup | `init`, `maintenance` |
| `PreCompact`, `PostCompact` | what triggered compaction | `manual`, `auto` |
| `Interrupt` | interrupt source | `user`, `session`, `system` |

Omitting the matcher makes the hook fire on every occurrence of the event.